Counsel for a clinic group is hiring a practitioner who lives in a neighboring state. She wants to be sure the research on the offer's post-employment limits goes beyond a simple yes or no.

The hiring-review skill in the employment-legal plugin of Anthropic's claude-for-legal repository gives Claude a list of points to note when researching whether a restrictive covenant, such as a non-compete, is enforceable in the employee's jurisdiction. Besides the type of covenant, they are:

- any salary or income threshold that conditions enforceability;
- any notice, consideration or garden-leave requirements;
- any industry-specific carve-outs, with healthcare and broadcasting as examples;
- duration and geographic-scope reasonableness tests;
- choice-of-law and choice-of-forum enforceability for out-of-state covenants.

The healthcare and out-of-state points both match her hire. The skill also tells Claude to cite primary sources and verify currency.